**We use Enterprise Frontier Safeguards on Amazon Bedrock today and want to turn on HIPAA readiness. Any catch?**

There is one, so ask your Anthropic account team before you turn it on. HIPAA readiness requires a Business Associate Agreement (BAA) with Anthropic. For a company with a BAA, Enterprise Frontier Safeguards (EFS, in beta) is not currently available on Amazon Bedrock.

The same limit holds for Claude Models on Google Cloud (Google managed). If you already use EFS on either of those two platforms, the conversation with your account team should come first, ahead of enabling HIPAA readiness.